**Q: How can I tell in advance whether Claude will be a reliable grader for my kind of task? Is there a checklist?**

You find out by testing. According to the Claude Cookbook recipe "Building evals" (March 3, 2024), the only way to know whether a model-based grader can grade your task well is to try it. A model-based grader is Claude scoring outputs against a rubric, a written description of what a correct answer contains, in place of a human.

Run the grader on your eval, then read some samples to see whether your task is a good candidate. For each sample, look at the output, the rubric and the label Claude assigned, and check whether you agree. If the labels don't hold up, human grading remains an option, as it can be used on almost any task.